Open rates are a consideration when Claude proposes subject lines for an email newsletter with Anthropic's marketing plugin, and it is told to offer 2-3 of them. The rest of the draft runs from preview text and a greeting through clearly ordered body sections to call-to-action button text and a sign-off, and it carries a reminder about an unsubscribe note. The instructions for this format sit in the draft-content skill of the anthropics/knowledge-work-plugins repository.